# How to Get a Zoom Meeting SDK for Windows Project to Compile and Link

These steps come from the Windows Meeting SDK troubleshooting checklist in the Zoom plugin, part of Anthropic's knowledge-work-plugins repository. They address Visual Studio compiler and linker errors.

**1. Put the system headers first.** Make `<windows.h>` the first include in every file, with `<cstdint>` immediately after it. The checklist gives this ordering for compiler errors such as `Error C2061: syntax error: identifier 'uint32_t'`.

```cpp
#include <windows.h>
#include <cstdint>
```

**2. Order the SDK headers.** Include `meeting_audio_interface.h` before `meeting_participants_ctrl_interface.h`. Any code that uses raw video data also needs `zoom_sdk_raw_data_def.h`. Related symptoms are `Error C3646: 'GetAudioJoinType': unknown override specifier` and `Error: use of undefined type 'YUVRawDataI420'`.

**3. Point the linker at the SDK library.** For `LNK2019: unresolved external symbol` or `Error: Cannot open file 'sdk.lib'`, right-click the project and choose Properties. Set Configuration to All Configurations and Platform to x64. Under Linker → General → Additional Library Directories, add `$(SolutionDir)SDK\x64\lib`. Under Linker → Input → Additional Dependencies, add `sdk.lib`.

**4. Match architectures.** The SDK and the project must be built for the same architecture, and the checklist specifies x64 for both.

**5. Make the DLL available.** The SDK's dynamic library, `sdk.dll`, has to be in the same directory as the executable or in PATH. The checklist's fix is to copy `SDK\x64\bin\sdk.dll` to the output directory.